A developer wondering where React Native integration and the required permissions pods appear in the sample for a Zoom meeting app on iOS can look at one file. According to the iOS setup notes for the Zoom Meeting SDK React Native wrapper, both are included in the Podfile of the package's sample project. Those notes belong to the Zoom plugin for Claude, a partner-built plugin in the GitHub repository anthropics/knowledge-work-plugins, and they record what was seen in that sample.